Nadia maintains an open-source library and is moving some automatic checks out of the project's `.claude/settings.json` and into the definition of a reviewer subagent that ships with the repository. She assumes the checks will start under the same conditions wherever they are declared.

In Claude Code the location matters. The checks are hooks, and hooks declared in the frontmatter of a project subagent follow a stricter workspace trust rule than hooks defined in settings files.

For settings files, the rule depends on the session type. An interactive session holds hooks back until the user accepts the workspace trust dialog for the folder or a parent directory whose trust extends to it. A non-interactive session, such as a `claude -p` run, treats the folder as trusted. Nadia shouldn't carry that behavior over to frontmatter hooks by assumption; she should test the moved hooks in a folder she hasn't yet trusted.